**Memo: what adopting Resumable Messages means for cost estimates**

*To the team that budgets the document-drafting service.*

Engineering proposes to enable Resumable Messages for calls to `claude-fable-5-1` on the Claude API. The feature lets a client resume an unfinished turn by sending back a resumption token. Whether to use it is our choice as developers. It is in beta, uses the beta header `resumption-2026-10-08`, and is provided under our agreement with Anthropic and the Beta Services section of the Service Specific Terms.

**Unit of cost.** Our spreadsheet treats a turn as a single request. With this feature, a turn may take a first request plus one or more resuming requests. The feature's own pricing governs how the requests of a turn are billed, and the estimate should be rebuilt on those terms.

**Retries.** When a resuming request hits a 429 error, a 5xx error or a stream `error` event, or its response never arrives, the client sends it again with the same token. Each retry that the API serves is billed, generates new output, and can run server tools again.

**Refused turns.** Refusals and fallback work with Resumable Messages: when one model refuses a turn, another model can take it over. The estimate should therefore allow for turns that involve more than one model. One restriction affects the retry code. A fallback credit token comes from a request made without Resumable Messages, so its retry must also omit `resumption`. A request with a fallback credit token and no resumption token otherwise fails with a 400 error and the code `resumption_token_required`.

**Limit on the benefit.** A token arrives only when a response ends. If the connection drops during a turn's first request, that request can't be resumed, and streaming error recovery applies instead.